The short name `claude-haiku-4-5` is a convenience alias on the Claude API. Like the other Claude 4.5 aliases, it resolves to the most recent dated snapshot of its minor version, so it is a pointer to an ID of the form `claude-haiku-4-5-20251001`. The similarly shaped `claude-sonnet-4-6` works differently. It belongs to the Claude 4.6 generation, points to nothing else, and is itself the snapshot of Claude Sonnet 4.6.